"Turn this webinar into content" was all Kwame planned to type. He manages communications for an engineering consultancy and needs pieces for the company blog, LinkedIn, and short social feeds, which all have very different shapes.

In Claude Cowork, the better prompt names each output format: a blog post, a LinkedIn thread, and three short social posts. Listing the formats tells the skill handling the request which channels to write for. The same insight from the talk then takes a different form in each place. For example, it becomes a 1,000-word article with H2s (second-level headings) for the blog and a seven-part sequence that leads with a hook for the thread.

Kwame's request therefore begins, "Draft a blog post, a LinkedIn thread, and three short social posts from this webinar."